Changing several issues at once in the Canopy project management app takes a list of issue UUIDs and one set of changes. An empty list does not pass, because `issueIds` needs at least one entry, and the changes in `update` must satisfy `UpdateIssueSchema`. The Zod object that pairs these two fields is `BulkUpdateIssuesSchema`, given in the Canopy build plan in Anthropic's archived `riv2025-long-horizon-coding-agent-demo` repository. Its fields are:

```typescript
issueIds: z.array(z.string().uuid()).min(1),
update: UpdateIssueSchema,
```